With nobody at the keyboard, a Claude Managed Agents run should answer its paused tool calls with a denial. A script launched by a build pipeline is an example of such an unattended run. In attended runs, the application may put the question to a person or evaluate its own rule. All of this decision-making is the developer's approval logic, typically a function such as `approve(event)` called from the Anthropic Java SDK stream loop that reads the session's events through `client.beta()`.